How long can an application count on a legacy Haiku model staying in service? For planning purposes, the period runs at least until October 15, 2026, because retirement will not come earlier than that day. The commitment is phrased as "not sooner than," so it names the earliest possible date without promising that retirement happens on it. This commitment applies to Claude Haiku 4.5, whose Claude API model ID is `claude-haiku-4-5-20251001`.